Putting one JSON file on a shared drive was Chidi's quick fix when his genealogy-records service began running agent jobs on two servers. Now both machines write to it at the same moment, and he no longer trusts its contents.

The file comes from Claude Platform's Python orchestration mode example, which fans tasks out to parallel subagents and passes each run through a journal:

```python
return journaled(prompt, lambda: run_subagent(model, prompt))
```

A local JSON file fits that deliberately small example. A harness for real workloads typically replaces it with durable journaling, meaning a store that meets two requirements. It survives process restarts, and it stays safe under concurrent writers across machines.

Chidi keeps journaling as a pattern, since it carries over to production unchanged. The part he swaps is the storage underneath, chosen against those two requirements.